**Five roles for AI in creative work**

Lesson 7 of the Claude Academy course "AI Fluency for Creative Work" is titled "AI roles as Delegation outcomes". A Delegation decision, in the sense the title uses, is a choice about what role AI takes in a piece of creative work, including no role at all. The lesson names five common outcomes of that choice:

1. No AI
2. Consultant
3. Tool Builder
4. Co-Creator
5. Medium

One question organizes the list: does AI-generated material appear in the final work the audience encounters? The question concerns the finished piece as people meet it, and it splits the five outcomes into a group of three and a group of two. No AI, Consultant and Tool Builder share one side of the line, the side where the audience meets no AI-generated material. Co-Creator and Medium occupy the other side, where such material does appear in the final work.

The grouping means that using AI and showing AI-generated material to an audience are separate matters. Consultant and Tool Builder are roles for AI, yet they stand beside No AI because the line is drawn at the final work.

The course offers these five names as a vocabulary for decisions. It also ties them to Diligence, another of its capitalized terms, by stating that every role carries a Diligence profile of its own. Two roles on the same side of the line, such as Co-Creator and Medium, therefore still have separate profiles.